To learn which design tool a company relies on before tailoring a plugin to it, the suggested method is to look for links to design files and for handoff discussions, and to search "Figma" OR "Sketch" OR "Adobe XD". This is the design entry among the tool-name searches in `search-strategies.md`, which sits in the cowork-plugin-customizer skill of the cowork-plugin-management plugin in Anthropic's knowledge-work-plugins repository.